**Ten years of Python packaging taught me how to read version numbers: major breaks, minor adds, patch fixes. Does `anthropic` stick to that?**

Mostly, with one caveat. The Anthropic Python SDK generally follows SemVer, the semantic versioning conventions at https://semver.org/spec/v2.0.0.html. Where it departs is that certain backward-incompatible changes may be released as minor versions instead of waiting for a major one. Three kinds qualify: changes that affect only static types without breaking runtime behavior, changes to library internals that are technically public but not intended or documented for external use, and changes that aren't expected to impact the vast majority of users in practice. So for the `anthropic` package, read a minor bump as generally compatible rather than guaranteed compatible.